Tomás maintains a nightly warehouse load that turns every blank number into zero. His manager saw a flat line of zeros for company-provisioned logins through June 2026 and concluded that nobody had used them.

That conversion erased a real distinction in the beta Get Connector Usage endpoint (Claude Enterprise plan, `read:analytics` scope). `managed_auth_distinct_user_count` (users on an organization-managed credential) and `individual_auth_distinct_user_count` (users on their own credential) are null, never 0, when:

- managed-auth reporting is not enabled for the organization;
- the value cannot be attributed to the row;
- the day had no credentialed requests and no managed-token mint events, meaning a managed credential being provisioned for a user's use of the connector;
- the day predates 2026-07-01, because the data is forward-only with no backfill.

Once such requests or mint events are observed and attributed, both fields populate and an empty bucket reports 0. Tomás should store nulls as nulls.